A public swimming pool's agent can now report lane bookings. Its developer wants to know two things: that the booking tool really answered, and that it would not have answered without the stored access.

The first two tests for a workload authorization grant settle this. Grants are a beta feature of self-hosted Claude Managed Agents in which a `wag` vault credential gets the agent an OAuth token for an MCP server. Both tests are read from the session's events.

1. Start a session with only the `wag` vault, ask for an MCP tool, and confirm the tool call if it waits. The events must include `agent.mcp_tool_result` with the tool's answer.
2. Repeat with no vault. A `session.error` event must show `no credential is stored` for this MCP server's entry.

Two refusal tests and a log check follow, and all must pass before agents rely on the grant.